A community choir's rehearsal-planning app is a small codebase with no infrastructure tooling at all. Its maintainer wants a repeatable way to manage the app's Claude agent and is weighing whether to learn Terraform for that one job.

Claude Managed Agents resources can be managed in two ways: with the Anthropic Terraform provider or with `ant apply`, a command of the Anthropic CLI. For a project that doesn't already use Terraform, `ant apply` is the recommended choice, so the choir app fits it and the maintainer has no need to adopt Terraform.

That recommendation is about projects without Terraform. A project that already uses it can declare the provider, whose only official source address is `anthropics/anthropic`. The provider is in beta, breaking changes are expected, and it should be run with Terraform 1.11 or later.